**Finding the release that knows a newer model**

A QA automation lead runs a Go harness in which Claude clicks through desktop and web screens, and he parses those actions from loose JSON himself. His team also wants to try newer models and needs to know which dependency version to pin.

Two releases of the Anthropic Go SDK matter. Version 1.79.0 (2026-10-07) added `claude-haiku-5-5` along with typed computer and browser toolset tool calls, which give him Go types for the calls he has been decoding by hand. Version 2.8.0 (2026-11-09) added `claude-fable-5-2` and `claude-mythos-5-2`.

For `claude-haiku-5-5` and the typed tool calls, he pins 1.79.0 or later. For SDK support of `claude-fable-5-2` or `claude-mythos-5-2`, he pins 2.8.0 or later. That second move passes through 2.0.0 (2026-10-21), where support for API version 2026-10-21 was a breaking change.